**Q: I keep seeing PR Steward mentioned alongside Claude Code. What is it, and whose GitHub account does it act under? Mine?**

PR Steward is an agent that works on your team's open GitHub pull requests. It doesn't act under your account. On GitHub it acts as the Claude GitHub App (github.com/apps/claude). If you run GitHub Enterprise Server, the identity is different: there PR Steward acts as the app that your own organization created. For each pull request it works on, PR Steward runs in a cloud session. When you plan branch rules or bypass lists, the actor to think about is therefore that GitHub App, since it is the identity that makes PR Steward's requests to GitHub.